`user.define_outcome` and `user.message` are the two events that can kick off a Claude Managed Agents (beta) session, and each suits a different job. `user.define_outcome` sets a goal graded against a rubric. Use it when the session's job is one deliverable: an artifact, a report, a PR or a dataset. Plain `user.message` suits conversational sessions and agents that answer a stream of questions or requests, such as Q&A, support or a solver. Decide by looking at what the session is for.